A two-person studio sells pottery classes through a website and is building a mobile app as well. The developer half of the pair needs customers to pay over the internet in both places and wants to know which routes have reference material behind them.

Online payments are one of the groups covered by the documentation bundled with the SumUp plugin for Claude. The SumUp online options it documents include the Checkout Widget, the Checkouts API, the React Native SDK, the Swift Checkout SDK, webhooks and alternative payment methods. These form part of the 18 integration types in the plugin's reference set. For the website, the developer can begin by giving Claude a sample prompt from the plugin's marketplace listing: "Add SumUp online checkout to my e-commerce site".